**Recovering a Code session that vanished from the list**

A Code session that is on this computer but no longer appears among the others in Claude Desktop can be restored to the list. The way to do that was introduced on 2026-12-17 in v19.39161.1. The user opens the page that shows all Code sessions and chooses the option named "Find missing sessions".